**`gen_ai.conversation.id` in Claude Managed Agents**

`gen_ai.conversation.id` is a string attribute on the OpenTelemetry spans of a Claude Managed Agents session. It holds the ID of the session thread that the span belongs to. Two groups of spans lack it. Anthropic SDK spans with no thread omit it unless you set the SDK's conversation ID option (`conversation_id`, with other spellings in some languages). Spans that the Claude API emits for Sessions API requests omit it too, except for requests made to one thread.